**Quick one, Python: is it `vault_id="..."` on session create for MCP auth in Claude Managed Agents?**

Close, but the parameter is plural and takes a list. Use `vault_ids`, and wrap the ID in brackets even when you have a single vault:

```python
vault_session = client.beta.sessions.create(
    agent=agent.id,
    environment_id=environment.id,
    vault_ids=[vault.id],
)
```

Here `client` is your SDK client, and `agent`, `environment` and `vault` already exist. A vault holds the stored OAuth credentials for MCP tools that require authentication, and Anthropic handles token refresh for you. Claude Managed Agents is in beta. On Amazon Bedrock most session samples need changes and some sections don't apply, so check the Claude Managed Agents for Amazon Bedrock guide there.